During live quiz nights, a pub-trivia host app asks Claude Opus 5.5 to settle disputed answers, and the room grows restless while it works. The developer wants faster rulings and needs to know the price in accuracy.

Lowering effort, the parameter for thinking, tool calling, and self-verification, from the default `medium` to `low` shortened Claude Opus 5.5's typical task in Anthropic's tests, and scores fell each time:

| Benchmark | Time | Score |
| --- | --- | --- |
| HLE | 30% less | 3.4 points lower |
| Internal physics problem set | 47% less | 14.0 points lower |
| DRACO | 84% less | 13.3 points lower |

These used 3, 4, and 3 attempts per task. Because both effects vary by task, he should run past disputes at each level in separate sessions and compare wait time against wrong rulings.